A developer is building a reporting tool that hands customers chart images made by Claude, and she wants those images to carry a signed record of their origin. She needs to know which platforms can supply that. The feature is Content Credentials (C2PA), signed provenance metadata that Claude adds at the moment it creates a supported file such as a PNG or JPEG. Because the credential is tied to file creation, it applies only where a platform offers Claude's file generation features. Those places are the Claude apps and the Claude Platform (API), including Claude Platform on AWS and Claude in Microsoft Foundry. Text watermarks reach further: supported models carry them when accessed through AWS, Google Cloud, or Microsoft Foundry.